**The "Platform-Aware Command" example: detecting the platform**

The "Platform-Aware Command" is a sample Claude Code slash command in the marketplace-considerations reference of the plugin-dev plugin's command-development skill. Its frontmatter sets `allowed-tools: Bash(*)`, and its body matches the output of `uname` against patterns to set a `PLATFORM` variable:

```bash
case "$(uname)" in
  Darwin*)  PLATFORM="macOS" ;;
  Linux*)   PLATFORM="Linux" ;;
  MINGW*|MSYS*|CYGWIN*) PLATFORM="Windows" ;;
  *)        PLATFORM="Unknown" ;;
esac
```

Output starting with `Darwin` means macOS, `Linux` means Linux, and `MINGW`, `MSYS` or `CYGWIN` means Windows. Anything else falls to the final `*` branch and is labeled Unknown.